**Customizing unsafe categories for Claude content moderation**

Unsafe categories, the named kinds of content that a Claude-based moderation system should flag (such as "Hate" or "Self-Harm"), are not a fixed set. They can be customized to fit the specific needs of an application. As an example, "Underage Posting" could be added to the categories by a website that wants to prevent minors from creating content.